**Agent creation went through with a 200, so my web tool config is validated for good, right?**

No. Claude Managed Agents (beta, header `managed-agents-2026-04-01`) validates `web_search` and `web_fetch` settings when you create or update an agent, and when you create or update a session that supplies `tools`. Each session then runs one more check at the moment it first initializes the tool. A setting such as `allowed_domains` or `user_location` can pass the first check and no longer be valid at the later one. When that happens, the session emits a `session.error` event and goes back to `idle`. It makes no retry, so waiting won't help. Have your client watch for `session.error`, correct the setting, and send a new `user.message`.